**The reference Python async tool loop and what it omits**

The reference Python loop for async tools on the Claude Messages API answers a slow tool call with a `"running"` result and sends the outcome later. To stay short, it leaves out five things:

1. Progress updates from running calls.
2. User messages after the first one.
3. Handling of failed requests beyond the SDK's retries.
4. The cases for server tools, the MCP connector and programmatic tool calling.
5. Settings such as the `thinking` parameter and `fallbacks`.

A production application adds whichever of these it needs.